# Troubleshooting Zoom Captions and Transcription on Windows: A Decision Guide

Use this guide when captions misbehave in an application built on the Windows Zoom Meeting SDK. The interpretations come from the captions and transcription guide in the Zoom plugin (GitHub repository anthropics/knowledge-work-plugins). `SDKError` is the result type of the calls made on the caption controller, `IClosedCaptionController`.

**If live transcription does not start,** read the `SDKError` that `StartLiveTranscription()` returned.

- `SDKERR_NO_PERMISSION` means that host rights are needed or the feature is disabled.
- `SDKERR_WRONG_USAGE` means that the feature is not available in this meeting.
- `SDKERR_SERVICE_FAILED` means that the service failed to start.
- `SDKERR_SUCCESS` means that transcription started.

The plugin's example prints any other value as a generic error.

**If a typed caption is rejected,** check the sender's privilege. `SendClosedCaption(captionText)` works only after the user has been assigned the closed caption (CC) privilege, which the host grants with `AssignCCPrivilege(userId, assign)`. For this call, the example reads `SDKERR_NO_PERMISSION` as no permission to send captions.

**If transcription runs but nothing is translated,** look at the meeting settings. Translation works only when multi-language transcription is enabled there.

**If unfinished text keeps arriving,** the application may be handling streaming updates. Every operation type other than `SDK_LiveTranscription_OperationType_Complete` represents a partial or streaming result, so only that type should be used as final text. Filtering by `GetMessageOperationType() == Complete` avoids those updates.